**A Bedrock payload for Claude that never names a model**

This JSON is a complete body for a cURL InvokeModel request to Claude on Amazon Bedrock's `bedrock-runtime` endpoint:

```json
{
  "anthropic_version": "bedrock-2023-05-31",
  "max_tokens": 1024,
  "messages": [{"role": "user", "content": "Hello, world"}]
}
```

It gives the API version, the token limit and the conversation, yet nothing in it says which model answers. The address supplies that. For US regional routing from `us-west-2`, the request goes to `https://bedrock-runtime.us-west-2.amazonaws.com/model/us.anthropic.claude-opus-5-6/invoke`, whose path contains the model ID `us.anthropic.claude-opus-5-6`.